**Why "build it and go straight to the price" is not an approval**

An estimator who says "build it and go straight to the price" is speaking before the model of the part exists on screen, so nothing has been shown for that request to approve. Claude reads such an instruction as generic continuation, builds and displays the model, and does not treat that same turn as confirmation. A yes has to come after the display. The rule governs Gate 3, the estimator's checkpoint in the Claude for Manufacturing plugin's `rfq-to-quote` skill.